**I'm new to Claude Code plugins. Replay Theater is in an Anthropic repo, so is it a supported product? And does it pull in other packages?**

It isn't a supported product, and it pulls in nothing else. Replay Theater, the mod for stepping through Claude's file edits, is shared as-is as part of the anthropics/claude-code-playground repository. Its README says: "Not an official Anthropic product; no support or maintenance is implied." For terms, it points to the repository's root README and LICENSE.

On packages, the dependency table lists None, and there are no third-party notices. Running it requires a terminal and Claude Code 2.1.287 or later, where mods load by default.